A grant writer pastes the same house style rules and reattaches the same budget spreadsheet every time she opens a fresh chat for another part of an application. She also wonders whether colleagues would see her half-finished drafts.

The new version of Claude projects, in public beta on Team and Enterprise plans, handles the repetition. Claude starts a thread for each piece of the work, and those threads share the project's instructions, so her style rules go there once. Cloud threads also start with the project's memory, and Context keeps the files, which is where the spreadsheet belongs.

Each new project is private to the user who creates it, and new projects aren't shared with other members. Her drafts stay with her, and she can't share the project with a coworker.